**Q: I've run closes for years, and we've always skipped the tiny balance sheet accounts altogether. I assume Anthropic's finance plugin takes the same view and only cares about the material ones?**

It takes a different view. Under its "Completeness" best practice, the reconciliation skill in Anthropic's finance plugin says to reconcile all balance sheet accounts on a defined frequency. Materiality determines how often an account is reconciled, not whether it is reconciled. The skill gives monthly as the frequency for material accounts and quarterly as the frequency for immaterial ones. To follow this practice, your small accounts would go on a quarterly schedule instead of being left out, while the material accounts would be reconciled every month.